Safari has the most limits among the four browsers in this compatibility list: version 14+ handles video and audio, screen share needs version 15+ and macOS 15+, and virtual background is unsupported. Firefox runs video, audio and screen share from 75+ but needs 90+ for virtual background. Chrome and Edge cover all four features from version 80+. These figures are the browser compatibility data that the Zoom plugin's video-sdk/web skill gives for the Zoom Video SDK for Web.